**Search your configuration for these model IDs**

If an application's settings contain `claude-haiku-5-5`, `claude-sonnet-5-5`, `claude-sonnet-5-6`, `claude-opus-5-5`, or `claude-opus-5-6`, it is calling a model that tests returned thinking blocks against the content before them. The same goes for `claude-mythos-5-1`, `claude-mythos-5-2`, `claude-fable-5-1`, and `claude-fable-5-2`. Those nine IDs, spread over five families, make up the supported model list for prefix checks on thinking blocks, a feature whose status on Claude Platform is stable.